**Q: rerank-3 or rerank-3-lite? No strong constraints yet.**

Start with `rerank-3`. Of Voyage AI's rerankers, the models that order a list of documents by relevance to a query, it has the highest accuracy and is the one recommended for most applications. Choose `rerank-3-lite` when latency and cost become the priority, since it is optimized for those.

Each has a predecessor you might meet in older code. `rerank-2.5` is the previous generation of `rerank-3`, and `rerank-2.5-lite` is the previous generation of `rerank-3-lite`. Context length won't decide the matter, as all four have 32,000 tokens, and all are called with `rerank()`.